**Q: What does the customer-inquiry-intake skill in Claude for Manufacturing actually output when it looks at an RFQ?**

It outputs a recommendation of `bid` or `no_bid` on the request for quote (RFQ), together with reasoning that an estimator can read and disagree with. This is Step 4 of the skill's bid/no-bid reference, titled "Recommend, never decide", in the Claude for Manufacturing plugin in Anthropic's anthropics/claude-plugins-official repository. The step comes after the request has been checked against what the plant can build and scored. The reasoning is part of the output because the estimator, the person who prices the job, makes the final call and needs to see why the skill leaned one way in order to accept or reject its view.